Truncation at the context window limit can land inside a thinking block when a Claude API conversation combines thinking with tools. Thinking tokens count toward the window, which is 1M or 200k tokens depending on the model. If accumulated tools, messages, tool calls and tool results leave too little room, the output is cut off while Claude is still thinking, and that turn has no text response. This can happen even on a model that strips previous thinking blocks, such as Claude Haiku 4.5.